**Q: A chatbot vendor that buys Claude access through us passed eligibility for Enterprise Frontier Safeguards. That covers everything they send, including their end users' chats, right?**

It doesn't. When your customer serves Claude to customers of its own, the onboarding steps for Enterprise Frontier Safeguards (EFS) reach only that customer's internal use.

You need the vendor's help to separate the traffic. If they're eligible and want EFS, have them tell you which requests are internal. Send those requests through a workspace with EFS on, carrying a user profile that the onboarding steps set up for internal use only. Requests from the vendor's own customers don't belong under that profile or in that workspace. For EFS coverage of those customers, ask your Anthropic account team.